**Replay source: the persistence question**

The replay source is whatever an application reads when it resumes a stored Claude API conversation. It is either the stored wire JSON, meaning the messages as they were exchanged with the API, or messages rebuilt from database or ORM objects. Under preserved thinking, on models such as Claude Fable 5.2, each `thinking` block requires the earlier conversation to match what produced it. The rebuild deserves a careful read, because edits to already-sent messages hide there.